**What is Anthropic's "Zero Trust for AI agents" guide, and who was it written for?**

It is a practical security framework for deploying autonomous AI agents in the enterprise. Anthropic published it on May 27, 2026, under its Claude Security product, and aimed it at security and risk leaders. The guide covers three broad areas: the new threat landscape, a tiered Zero Trust architecture, and defensive operations built for AI-accelerated attacks. Zero Trust, as Anthropic uses the term there, means trusting nothing, verifying everything, and assuming that a breach has already occurred.